**The two-app Slack setup for the daily-brief quickstart**

Two Slack apps are what the README of daily-brief, a Claude Managed Agents quickstart in anthropics/claude-quickstarts, recommends when the source channels the agent reads are sensitive. One app is read-only and is used for the sources. The other has the `chat:write` scope and is invited only to the destination channel where the brief is posted. They are stored as two credentials in the vault, the resource that holds the agent's Slack and GitHub credentials.